A web developer maintaining a recipe site is ready to publish her first MCP server under the site's domain. She has heard that uploading one small file is enough to prove the domain is hers, but not what goes in it or in which order things happen.

HTTP authentication for the official MCP Registry (in preview) takes three steps with the `mcp-publisher` CLI:

1. In the server project directory, generate a file named `mcp-registry-auth` from a public/private key pair. It holds a line such as `v=MCPv1; k=ed25519; p=${PUBLIC_KEY}`.
2. Host that file at `/.well-known/mcp-registry-auth` on the domain.
3. After the file is hosted, log in with `mcp-publisher login http`.

The order matters because the Registry requests the file when the login command runs. It needs a `200 OK` response and does not follow redirects, so a `3xx` answer fails verification.